**The Claude Managed Agents cURL snippet I was given contains `"${HEADERS[@]}"`, and I don't know what that expands to. Is it a curl feature?**

It is a bash array that you define yourself, holding four `-H` options: content type, API key, API version and the Managed Agents beta flag. With `ANTHROPIC_API_KEY` exported, define it once and reuse it when posting a tool configuration to the agents endpoint:

```bash
HEADERS=(
  -H "Content-Type: application/json"
  -H "x-api-key: $ANTHROPIC_API_KEY"
  -H "anthropic-version: 2026-10-21"
  -H "anthropic-beta: managed-agents-2026-04-01"
)

curl -X POST https://api.anthropic.com/v1/agents \
  "${HEADERS[@]}" \
  -d '{
    "name": "Restricted Agent",
    "model": "claude-opus-5-6",
    "tools": [
      {
        "type": "agent_toolset_20260401",
        "default_config": { "enabled": true, "permission_policy": { "type": "auto" } },
        "configs": [
          { "name": "bash", "enabled": false },
          { "name": "web_fetch", "enabled": false },
          { "name": "web_search", "enabled": false }
        ]
      }
    ]
  }'
```

The JSON after `-d` carries the tool settings, and the array supplies the headers.